Ports 8000, 3000 and 3100 belong to the API, the storefront and the merchant portal of the ACME retail demo in anthropics/commerce-agents. To get the storefront and the portal together on a single API, pass `--all` to the launcher script:

```bash
python scripts/run_demo.py retail --all
```

For only the portal and API, use `python scripts/run_demo.py retail --merchant`. For only the storefront and API, run `python scripts/run_demo.py retail` without a flag.